Getting a generated prompt back into Claude is the final step, and the user reaches it by adjusting controls and exploring visually in an HTML page instead of writing the prompt by hand. That sequence of adjusting, exploring and copying is how a person works with a playground, the single-file explorer produced by the Playground plugin in Anthropic's claude-plugins-official repository.